**Two storage settings, two kinds of evidence**

Enterprise Frontier Safeguards (EFS), in beta on Claude Platform on AWS, is set up in three parts: adding cloud resources, turning EFS on for a workspace, and checking the result. The check has two halves because a workspace has two storage settings, and both must be confirmed before real traffic flows.

The first setting, **Sealed Safety Data storage**, receives prompts, responses and model reasoning encrypted in Anthropic's format, which your team can't read. Its evidence is in Amazon S3. You send test requests free of sensitive data and look for new objects under `slab/` or `safeguards-data/slab/` in the selected bucket. They begin to arrive once the bucket selection has taken effect. Until then, Sealed Safety Data might go to Anthropic-managed storage. Hold real traffic for 10 minutes counted from the first new object.

The second setting, **Safety Case and Transcript storage**, receives the Transcripts and Safety Cases that your team reads. Its evidence is in the Claude Console. Select the workspace on the Workspaces page and compare **Cases, transcripts**, under **Data retention**, with the bucket you chose.

Each half can come out inconclusive or wrong. A bucket that another workspace already feeds gains new objects regardless of your change, so those objects show nothing, and you ask your Anthropic account team before going live. A **Cases, transcripts** entry that is absent or names a different bucket also goes to the account team first. The reading **Not copied to your storage** has a self-service remedy: on the workspace's Data retention page (platform.claude.com/data-controls/retention), pick your bucket under **Safety Case and Transcript storage** and click **Save**.